**We'd rather not switch Auto on for everyone on day one. Is there a way to pilot it with a small group, or try it myself as an admin first?**

Both are possible with Auto, the model router in unified Claude, which is in beta for Enterprise plan organizations. For a small pilot, enable it for a custom role in the "Auto model for unified Chat and Cowork" setting. If no custom role exists yet, create one and add the members to it before you do this.

For an admin-only test ahead of any member rollout, choose "Owners and Admins only." You can also choose "Default for specific roles" and select Owners, Admins, or both.